Claude Models on Google Cloud (Google managed) and Microsoft Foundry (hosted on Anthropic) share a single model list for mid-conversation system messages, the `role: "system"` entries appended to `messages`. On both platforms the feature is available through the Messages API for these models:

- Claude Fable 5.2, Claude Fable 5.1, Claude Fable 5
- Claude Mythos 5.2, Claude Mythos 5.1, Claude Mythos 5
- Claude Opus 5.6, Claude Opus 5.5, Claude Opus 5, Claude Opus 4.8
- Claude Sonnet 5.6, Claude Sonnet 5.5
- Claude Haiku 5.5